Purple gradients, the Inter font, uniform rounded corners and excessive centered layouts are four design choices that Claude is told to leave out of an artifact so that the result avoids what people often call "AI slop". The instruction appears under Design & Style Guidelines, flagged as very important, in web-artifacts-builder, the skill in Anthropic's anthropics/skills GitHub repository for creating elaborate claude.ai HTML artifacts.